**Acknowledging Zoom webhooks with a 200**

Receipt of a Zoom webhook is acknowledged with a 200 response in the partner-built Zoom plugin's meeting-lifecycle example, and that holds even for events the code has no case for, which are simply logged. The response comes after a `switch` on the event name, using `event` and `payload` pulled out of `req.body`. All of this sits in an Express.js route declared as `app.post('/webhook', express.json(), ...)`, which ends as follows:

```javascript
    default:
      console.log(`Unhandled event: ${event}`);
  }

  // Respond with 200 to acknowledge receipt
  res.status(200).send();
});
```